**If I continue a teammate's shared Claude Science chat, am I going to mess up their original? And do I need them to resend the data files?**

Neither is a concern. Continuing a shared Claude Science chat starts a chat of your own, and your teammate's chat doesn't change. Your new chat keeps a copy of the shared messages and files, including the files your teammate attached.

You can start that chat by selecting **Continue in your own chat** at the bottom of the shared chat, or by sending a comment on part of a figure or table. This works on a computer, on Team and Enterprise plans without HIPAA compliance enabled, for chats shared by someone in your organization. When you're the one sharing, remember that teammates who continue keep your attachments too.